The anthropic-sdk-ruby CLAUDE.md sets three expectations for error handling in new code for the Anthropic SDK for Ruby. New code reuses the existing error types rather than adding types or raising bare `StandardError` or `RuntimeError` for SDK conditions. It keeps the original exception as `cause`. It also leaves the mapping of HTTP statuses to `APIStatusError.for`, the factory that picks an error subclass by status.